`lspRecommendationNeverPlugins` is a list in `~/.claude.json`, Claude Code's own configuration file. It matters after you choose **Never for this plugin** in the **LSP plugin recommendation** dialog, which stops that dialog from offering a particular code intelligence plugin (a plugin that connects Claude Code to a language server). Entries are ids in the form `name@marketplace`. Remove a plugin's id from the list and Claude Code can offer that plugin again.